**Q: I wrote `Edit, Write` as my Claude Code hook matcher, and a coworker says it has to be `Edit|Write`. Who's right? And will either one catch tools with similar names?**

Both spellings work on tool events. `Edit|Write` and `Edit, Write` are each a list of exact strings, and each matches the `Edit` tool or the `Write` tool exactly. Because the comparison is exact, a longer name like `NotebookEdit` doesn't match.

Other exact-string matchers follow the same rule. `code-reviewer` matches only that agent type. `Bash` matches the Bash tool, with one addition to remember: on the `PreToolUse` and `PermissionRequest` events it also matches Monitor commands.

Your coworker would be right for the `FileChanged` and `StopFailure` events, where only `|` separates alternatives.